`wfp_loopback_mismatch` is the error code that Anthropic Sandbox Runtime (srt) on Windows (alpha) raises when a session asks for a loopback mode other than the one installed on the machine, in either direction. Such a session does not start. `initialize()` rejects with a `WindowsSandboxError` carrying this code, and `srt-win exec` exits 19 with the same code on its error line and launches nothing. The dependency check reports the mismatch as an error when it is given the configuration. Each of these names the one install command to run.